**Our PAC script is sometimes sluggish. What does Claude Desktop on 3P do with a new session while it's waiting for an answer?**

In Claude Desktop 20.24353.0 or later, when a PAC (proxy auto-configuration) script pinned with `egressProxyPacUrl` takes more than 2 seconds to answer, new sessions use a proxy that the script named earlier for your inference endpoint. Should that proxy block the endpoint, requests fail.

Direct connections are possible in two situations. A session that starts before the script has named any proxy connects directly. A session can also connect directly when the script allows `DIRECT` and the proxy accepts no connection.